# Decision guide: what the quoting chain does with each kind of input

In Anthropic's Claude for Manufacturing plugin, a reference implementation provided without warranty, the treatment of a request for quotation (RFQ) depends on what the customer sent and what the plant has on file.

**Is the RFQ a drawing?** The chain uses its dimensions, tolerances and notes to build the part in Autodesk Fusion. The model, the tolerance reading and the list of operations are shown for approval before setup hours and cycle times are derived.

**Does the part resemble one the plant already makes?** Work begins from the existing part's model, saved as a new document so that the original is never touched.

**Did the customer supply a 3D STEP file?** The file is read, not rebuilt.

**Are there only written specs?** Without a drawing the result is a budgetary estimate and never a firm quote.

**Is cutting data on file?** If so, per-operation setup hours and cycle time are taken from the CAM toolpath, the programmed machining path. If not, they are derived from the features.

**Is Fusion unavailable?** Quoting continues on a lower-ranked basis for estimating, and the chain states that it has done so.

## What the estimator sees afterward

The internal sheet labels every operation with the origin of its hours. Four origins are possible:

- a current routing
- closed-job actuals
- the design
- first principles

Alongside the label, the sheet gives the spread and shows how far two sources disagree. Actuals that look like backflushed standards, meaning recorded hours that appear to repeat the standard, are flagged and are never ranked above the design. None of the hours, ranges or basis labels appear on the quote that goes to the customer.